**The first human turn in Claude Sonnet 5 coding products**

The first human turn is where a Claude Sonnet 5 coding agent should receive the task, the intent behind it, and the relevant constraints. This is especially important when the product limits how often users must interact. A well-specified, clear, and accurate description given upfront can help maximize autonomy and intelligence while minimizing the extra tokens spent after user turns. Ambiguous or underspecified prompts delivered progressively over multiple turns tend, by comparison, to reduce token efficiency and sometimes performance.